**Q: My Claude Code hook returns `additionalContext`, but nothing appears in the chat. Did it fail?**

An empty chat doesn't indicate failure, because `additionalContext` is not displayed as a chat message. This field in a hook's JSON output passes a string into Claude's context window. Claude Code wraps your string in a system reminder and inserts it into the conversation at the point where the hook fired. Claude then reads the reminder on the next model request, while the interface shows no message for it.

If you want a warning for the person at the keyboard, the universal `systemMessage` field is the one meant for the user, although some events discard it or deliver it somewhere other than the transcript.